**`permissions.blockReadsOutsideWorkingDirectories` in Claude Code: removing the key**

`permissions.blockReadsOutsideWorkingDirectories` is a Claude Code setting whose block persists in a running session after you remove the key. Although most edits to `permissions` apply without a restart, deleting this key mid-session leaves the file tools enforcing the block. Lifting it takes two steps. First remove the key from every settings file that sets it, then restart each session that is running.